Ingrid writes Python tools for a small investment firm. Before each committee meeting, a partner wants a workbook of holdings with risk figures, suggested allocation changes, and slides to present. Claude Skills for Excel and PowerPoint, which let Claude generate those files, cover this work.

In "Claude Skills for financial applications" (Claude Cookbook, October 15, 2025; Anthropic Python SDK 2.0.0 or later, `claude-sonnet-5-5`), the portfolio analysis workflow produces portfolio analytics workbooks, investment committee presentations, and risk metrics and rebalancing tools. The committee deck comes from this call:

```python
investment_response, investment_results = create_skills_message(
    client,
    investment_deck_prompt,
    [{"type": "anthropic", "skill_id": "pptx", "version": "latest"}],
    prefix="investment_committee_",
)
```

`create_skills_message` is the function that the notebook calls for each document. It takes the Anthropic client, the prompt text describing the deck, and the Skill list, and it returns the response and file results. One suggested experiment is a custom portfolio with different asset classes.